**Q: Takeaways from the Andela/Anthropic scheduled tasks session? Anything to use afterward?**

Two things: ready-made prompts and a one-week challenge. The webinar, titled "Scheduled tasks: hand Claude the work you repeat every week," was scheduled for Dec 22, 2026, as a live session on having Claude run recurring work on a schedule. Anthropic's page for the event lists both items under "What to take home." The goal of the one-week challenge is for each attendee to schedule a first task. The page also says that attendees leave the session knowing how to write that first one.